**Questions and answers: subagents and Skills in Claude Code and the Agent SDK**

The answers follow Anthropic's guide "Skills explained" (March 5, 2026). Skills are folders of instructions, scripts and resources, and subagents are self-contained agents with their own context and tool permissions.

**Can a subagent use a Skill?**
Yes. In Claude Code and the Agent SDK, subagents can access and use Skills just like the main agent.

**What does that look like?**
Anthropic illustrates it with two pairings. A python-developer subagent uses the pandas-analysis Skill to perform data transformations that follow team conventions. Meanwhile a documentation-writer subagent uses the technical-writing skill so that API documentation is formatted consistently.

**Do many Skills crowd the context window?**
Anthropic says progressive disclosure prevents that. Claude first scans only metadata (descriptions and summaries) for relevant matches. A match causes the full instructions to load, and executable code or reference files follow only when needed.

**Where is subagent configuration available in the guide's research agent example?**
The step that configures subagents is labeled "Claude Code/SDK only".

**How is a sample subagent written?**
It has a name, a description of what it does and when to use it, and a tools list. A `---` separator comes next, followed by role instructions. The technical-analyst sample opens this way:

```
name: technical-analyst
description: Analyze technical architecture, implementation approaches, and engineering decisions. Use for technical competitive analysis.
tools: Read, Bash, Grep
---
You are a technical architect analyzing competitor technology choices.
```